# Comparison: Session Storage and Secure Storage for OAuth `state`

An OAuth app must remember its `state` value, the random string that defends against Cross-Site Request Forgery (CSRF), between the redirect to Zoom and the callback. The Zoom plugin, a partner-built Claude plugin in Anthropic's knowledge-work-plugins GitHub repository, shows two places to keep it.

| Step | App with a server-side session | Mobile app without one |
|---|---|---|
| Generate | `crypto.randomBytes(16).toString('hex')` | `generateRandomString()` |
| Save | `req.session.oauthState = state` | `SecureStore.setItemAsync('oauth_state', state)` |
| Read in callback | `req.session.oauthState` | `SecureStore.getItemAsync('oauth_state')` |
| Remove | `delete req.session.oauthState` | `SecureStore.deleteItemAsync('oauth_state')` |

**With a session.** In the plugin's example that combines `state` with PKCE (protection against authorization code interception), the `/auth` route builds `state` from 16 random bytes encoded as hex and stores it in the session. The same route generates a `code_verifier` and `code_challenge` pair and saves the verifier beside it:

```javascript
const { code_verifier, code_challenge } = generatePKCE();
req.session.pkceVerifier = code_verifier;
```

**Without a session.** A mobile app lacking server-side sessions uses secure storage instead. When the callback arrives, it compares the received state with the stored one and throws a "CSRF detected" error if the two differ.

**Cleanup in both.** Each version ends by removing the value. The plugin's OAuth skill names reuse of `state` as a common mistake, because a value that stays in the session after verification can be used again. Running `delete req.session.oauthState` once it matches limits it to a single use, and `deleteItemAsync` is the cleanup step in the mobile version.